Free, Pro, Max, Ultra and Team are the Claude plans on which users can use their Claude account to create an account with a supported plugin or log in to one. Anthropic named these five plans on December 16, 2026 as the ones covered by the beta. The feature they have access to is Sign in with Claude.